`inferenceStreamIdleTimeoutSec`, the Stream idle timeout key for the Gateway provider in Claude Desktop on 3P, overrides a related value from Claude Code. As long as the key is set, it takes priority over `CLAUDE_STREAM_IDLE_TIMEOUT_MS` in Claude Code's managed settings. This precedence covers sessions that the Claude Desktop app starts, and it holds only while the key has a value.